**Q: Slightly nervous question: if I let Claude loose on my Blender project, is it overwriting my .blend file on disk as it goes?**

No. Through the Blender connector, which runs with Claude Desktop, Claude operates on the scene you have open, using Blender's Python API, rather than editing the .blend file directly. Whatever Claude changes applies to your current Blender session. Those changes are written to disk when you save in Blender. So if you ask Claude to rename objects or clear out unused data, you see the result in the open scene, and it reaches the file at your next save. You can also ask Claude to show the Python code before it runs.